**Q: Can my Claude Managed Agents agent remember what it learned yesterday when I start a new session today?**

Use a memory store, the feature that gives agents in Claude Managed Agents (beta) persistent memory across sessions. You attach one to a session as a `memory_store` session resource. Memory stores support preconditions, versions and redaction. On a self-hosted sandbox, where tools execute in your own infrastructure, the SDK worker syncs a local copy.

Beta headers need some care. The SDK sets `agent-memory-2026-07-22` on `client.beta.memory_stores.*` calls, and adding `managed-agents-2026-04-01` to such a request returns a 400. Attaching a store to a session is a session call and still uses `managed-agents-2026-04-01`.